**Q: Prereqs for the Promptfoo evals in the claude-cookbooks RAG cookbook?**

You need node.js and npm installed on your system. The evaluation in Anthropic's Retrieval Augmented Generation (RAG) cookbook, part of the claude-cookbooks repository, is run with Promptfoo, and there are two ways to get that tool: install it with npm, or run it directly with npx. The cookbook takes the npx route, so its commands all begin with `npx promptfoo@latest`, as in this one:

```
npx promptfoo@latest view
```

If node.js and npm are missing, the cookbook points to npm's guide on downloading and installing them at https://docs.npmjs.com/downloading-and-installing-node-js-and-npm.